**A field extraction prompt for use with Claude citations**

This extraction prompt is sent to the Claude API as the text block beside a document that has citations enabled. It lists the wanted fields, fixes the line format, requests a citation for every line, and limits what follows the colon to the bare value. The version below targets a plain text document reading "The grass is green. The sky is blue."

```text
Extract these fields from the document: grass_color, sky_color.
Answer with one line per field in the form "field: value", and cite the document for each line. After the colon, write only the value, with no explanation or quotation.
```